**My Managed Agents client posts a message, then connects to the event stream, and sometimes misses the early status change. I figured the server would hold those events until I connected. Are they gone?**

The server doesn't deliver them on that stream, but you can still read them. In Claude Managed Agents, events emitted before the SSE stream opens never arrive on it, and that includes fast status transitions. List the session's events with `GET /v1/sessions/{id}/events` to see what you missed. This TypeScript order, using your own helper functions, causes the problem:

```ts
// Wrong - events emitted before the stream opens never arrive on it
await sendMessage(sessionId, text);
const stream = await openStream(sessionId);
```

Swap the two lines so that the stream is open before the message goes out.